"Bug" and "security" are the two tags an online chess platform applies most, and both hide very different requests. One player cannot finish a game because the clock freezes, while another politely notes a misaligned button. One reports an odd login last week, while another describes an attack happening right now.

Anthropic's example intent taxonomy for ticket routing with Claude places related topics under different user intents. Software bug is a subcategory of technical issue, but bug reports belong to feedback. Urgent security issues fall under emergency support, while suspicious activity reports fall under security concerns.

A developer adopting these categories for a Claude API classifier could send the frozen clock to technical issue, the button note to feedback, the odd login to security concerns and the live attack to emergency support. Defining each pair clearly matters, because Claude's routing effectiveness tracks how well-defined the categories are.